Human feedback in RLHF (reinforcement learning from human feedback) takes the form of a ranking. A set of at least two example texts is put in order by human preference. The reinforcement learning process then pushes the language model toward outputs that resemble the texts placed higher in that order. Claude, the assistant built by Anthropic, is among the models trained with this technique.